**Is there any way for Claude to notice JavaScript errors, or is it limited to what's visible on the page?**

The Claude API's browser use tool has `read_console` for this, an optional member that's disabled until you enable it:

```json
{
  "type": "browser_toolset_20260801",
  "configs": {
    "read_console": { "enabled": true }
  }
}
```

Do so only when your executor implements it and the task calls for it. A call returns the tab's log, warning, and error entries as text, one per line, so Claude can trace an unresponsive button to a script error instead of taking more screenshots. The page controls that output and it often includes secrets. Before returning it, redact credential-like values you'd rather keep out of Claude's context, and truncate very long entries.